A reader of an ML or AI paper may want the code, data or model that goes with it. Claude can find code repositories, datasets and models linked to papers, on GitHub, Hugging Face and Zenodo, when a particular literature search connector is added. On the Claude marketplace, that connector appears under the name Lacuna Research.